`providers/cais/ask-caisey.md` is a rules file in Anthropic's Claude for Financial Advisors plugin (GitHub repository anthropics/claude-for-financial-advisors). It governs a read of CAIS, meaning a query put to CAISey, CAIS's assistant, through the `ask_caisey` tool. The file tells Claude that every read opens a thread of its own, so the first question is sent with no `session_id`. Claude must never use a session ID handed over in its dispatch, listed by `list_caisey_sessions` or seen anywhere else. It must also never list, read back or continue an earlier thread, even when it was given the tools that do those things.